Checking a change in Rosa's inventory service takes four commands and some knowledge of the environment that only she has. She wants Claude Code to run those checks without her.

In Anthropic's AI-native SDLC playbook (August 2026), setting up this feedback loop falls to the engineer running the session. It has no prerequisites. The infrastructure is a test suite and a build that run locally with one command each.

Rosa's first step is to wrap the sequence in a single target, such as `make test` or `npm test`, that exits non-zero on failure. Next, she lists each command in the Commands section of CLAUDE.md, the file Claude reads at the start of a session, with an example of healthy output. A line from the playbook's sample CLAUDE.md verification block states an expected result:

```
- Build: make build (must finish with "Build succeeded")
```